Claude Fable 5.2 without subagents posted these results on Anthropic's internal defect-search benchmark, run on Claude Managed Agents on November 3 to 4, 2026, before the model's release:

| Effort | Mean F1 | Mean cost per run |
| --- | --- | --- |
| `low` | 0.866 | $357 USD |
| `medium` | 0.877 | $378 USD |
| `high` | 0.909 | $563 USD |

No other configuration matched these means. At each of the three levels, Claude Fable 5.2 beat Claude Opus 5.5 alone at `medium` and at `high`, while costing 1.5 to 2.8 times as much.